An aquarium's exhibit-planning assistant has had one session open for days. After an administrator edits the workspace's location settings, a curator's next note bounces, yet the chat window shows it as sent.

In a Claude Managed Agents (beta) session with async tools, one condition to check is inference geography. The API rejects a message that you send while the workspace doesn't allow the session's inference geography. This differs from the stops at which a message is accepted and either leaves the agent's scripts open or ends them.

The app should check the API's response before it displays a note as delivered, and it should keep the curator's text. The rejection applies while the mismatch lasts, so the developer's next step is to compare the session's inference geography with what the workspace allows.